**Can Claude answer questions about things that happened after it was trained?**

*I'm new to the Claude API. My app needs answers about this week's news, and I assumed a model is stuck at its training date. Is there a built-in fix?*

There is: the web search tool. It connects Claude directly to live content on the web, so a reply can draw on information newer than the model's knowledge cutoff, which is the point where its training data ends. The response also carries citations, meaning references to the sources Claude took from the search results, so your users can see where a claim came from. In the Messages API you turn the tool on by listing it in `tools`:

```json
{"type": "web_search_20250305", "name": "web_search"}
```